**Q: Am I correct that a Zoom tracking ID set through the Meeting SDK Web shows up in webhook data too, and not only in reports?**

Yes. The partner-built Zoom plugin in Anthropic's knowledge-work-plugins GitHub repository has a Meeting SDK Web reference that names three places where tracking IDs appear: meeting participant reports, dashboard analytics and webhook payloads. A tracking ID is the `trackingId` value your application passes when a user joins a meeting, and it serves to identify that user across sessions. Webhook payloads are therefore one of the listed places to find the value, alongside the participant reports for a meeting and the analytics in the dashboard.